**Q: I want Claude Code to get its policy from a script we deploy instead of a static file. How do I tell it which program to run? Does it look in a standard location?**

There is no standard location. In Claude Code's managed settings, the `policyHelper` object configures an executable that computes managed settings at startup, and its `path` field names that executable. `policyHelper.path` has no default, so you must supply it whenever you set `policyHelper`. In `managed-settings.json` it looks like this:

```json
{
  "policyHelper": {
    "path": "/usr/local/bin/claude-policy"
  }
}
```

Keep `policyHelper` as an object with `path` inside it. A bare path string as the value of `policyHelper` is invalid: Claude Code reports it as a dropped entry and starts without running any helper.